**Q: I created a Claude Managed Agents agent with `effort: "high"` and got no error. How do I know the setting actually took?**

A successful call doesn't prove it. Read the response of `client.beta.agents.create`, which echoes the resolved model configuration, including fields you omitted. An agent created with `"effort": "high"` shows `high`, and one created without `effort` shows the model's default. If `effort` comes back as `None`, your organization's beta header doesn't carry the feature yet. The field is dropped rather than rejected, so this echo is where you catch it. Managed Agents uses the `managed-agents-2026-04-01` beta header, and `model.effort` needs the Python SDK at `anthropic>=0.118.0`.

```python
# agent is the object returned by client.beta.agents.create(...)
effort = getattr(agent.model, "effort", None)
print(f"{agent.name}: effort={effort and effort.type}")
```